**A colleague told me that since Claude Code 2.0.60, several terminals can connect to the VS Code IDE server at the same time, and that this stayed in the following release. Is she right?**

She is right about the first half only. Claude Code 2.0.60 did add VSCode support for multiple terminal clients connecting to the IDE server simultaneously. The feature did not survive the next version, though: Claude Code 2.0.61 reverted it, and the changelog gives responsiveness issues as the reason. That revert is the only entry listed for 2.0.61, so the feature was present in 2.0.60 and taken back out one release later.